**How much to specify when asking for a spreadsheet or slide deck**

A developer who wants particular categories, formulas or formatting in a generated file should spell those requirements out in the prompt. One who is content to leave the details open can send a single sentence, for example "Create an executive summary presentation with 3 slides about Q3 results" or "Create a quarterly sales report Excel file with revenue data and a chart". Both styles work with the Anthropic-managed `pptx` and `xlsx` skills, which handle the complexity. The October 14, 2025 Claude Cookbook Skills tutorial presents both, using the beta Skills feature with `claude-sonnet-4-6` by default.